# Worked example: clearing errors and warnings from a new Claude Code marketplace

A developer starts a marketplace, a catalog of Claude Code plugins, and runs `claude plugin validate .` from its directory after each edit. The messages arrive as errors or as warnings.

**First run.** The marketplace name was pasted in with a newline inside it. The validator reports the error `Marketplace name cannot contain control or bidirectional-formatting characters`, and the developer deletes the character. An escape character triggers the same error, and plugin names have an equivalent message. On a Claude Code version before v2.1.247, the only report for this marketplace name was `Marketplace name impersonates an official Anthropic/Claude marketplace`.

**Second run.** Two warnings describe gaps in the file. `Marketplace has no plugins defined` appears because `plugins` has no entry yet, and `No marketplace description provided` appears because the top-level `description` is absent. The developer adds a description and a first entry.

**Third run.** The new entry is named `_helper`, and an error says `Claude Code cannot install plugin "<name>"`. Both parts of a plugin id, written `plugin@marketplace`, are limited to a-z, A-Z, digits, `.`, `_` and `-`, and each has to begin with a letter or digit. The underscore is a permitted character but cannot come first, so the entry becomes `helper`. A marketplace name with the same fault gets an error that Claude Code cannot install plugins from that marketplace.

**A last check for Claude Desktop.** Desktop accepts marketplace and plugin names up to 128 characters long, built from letters, digits, `.`, `_`, and `-`, and starting with a letter or digit. Any other name produces a warning such as `Plugin name "<name>" is not accepted by Claude Desktop`. The name `helper` fits those limits.